**Q: Does the pause call on a self-hosted Claude Managed Agents server tell me who paused the agent and when? I'd like to log that.**

Yes. The response is the agent object, and its `status` carries those details. Here is a shortened example for a request made with the server API key:

```json
{
  "id": "agent_local_011CYm1BLqPXpQRk5khsSXrs",
  "type": "agent",
  "status": {
    "type": "pausing",
    "paused_reason": {
      "type": "manual",
      "paused_by": { "type": "api_actor", "api_key_id": "server" },
      "paused_at": "2026-11-30T19:47:31.371070Z"
    }
  }
}
```

Log `status.paused_reason`: `type` is `manual`, `paused_by` identifies the actor, and `paused_at` is the timestamp. The server API key shows up as an `api_actor` whose `api_key_id` is `server`. Note that `status.type` is `pausing` at this point, so the pause hasn't finished yet. Retrieve the agent again until the value reads `paused`, which usually takes up to 30 seconds.